A developer at a game studio signs in to everything through `gcloud`. She has been asked to add an owner tag to the container where a playtesting agent keeps its memories, and she needs the right address and credentials for her cloud.

For Google Cloud (Anthropic managed), the Claude API's beta Update a Memory Store request is a POST to `claude.googleapis.com`. The path contains her project, the `global` location and her workspace ID, and the bearer token comes from `gcloud`:

```bash
curl https://claude.googleapis.com/v1/projects/$ANTHROPIC_GOOGLE_CLOUD_PROJECT/locations/global/workspaces/$ANTHROPIC_GOOGLE_CLOUD_WORKSPACE_ID/invoke/v1/memory_stores/$MEMORY_STORE_ID \
    -H 'Content-Type: application/json' \
    -H 'anthropic-version: 2026-10-21' \
    -H 'anthropic-beta: agent-memory-2026-07-22' \
    -H "Authorization: Bearer $(gcloud auth application-default print-access-token)" \
    -d '{}'
```

She sets `$MEMORY_STORE_ID` to the memory store's `memstore_...` ID and replaces `{}` with `{"metadata": {"owner": "playtest-team"}}`. Metadata keys she omits keep their values. The update fails with HTTP status 400 on an archived store.